Before starting a deep debugging session on a Zoom Meeting SDK integration, a developer can first rule out the failures that occur most often. The partner-built Zoom plugin for Claude, kept in Anthropic's knowledge-work-plugins repository, supplies a short checklist for that step. By its own description the checklist is optional, since the agent-skill standard uses `SKILL.md` as its entrypoint and this file is only a recommended convention. It lives at `skills/meeting-sdk/RUNBOOK.md` under the title Meeting SDK 5-Minute Preflight Runbook.